When you want a Claude Science analysis written up with its numbers traceable through footnotes to their sources, make the request to Claude in the chat. If you would like the result as a Word file, say so in that request. What Claude gives you is a report of the analysis.